# The Output Format of the `/legal-response` Skill

The Legal Productivity Plugin, kept in Anthropic's GitHub repository anthropics/knowledge-work-plugins, is built for in-house legal teams. Its `/legal-response` skill drafts replies to common legal inquiries from configured templates, and it prescribes one layout for the result:

```
## Generated Response: [Inquiry Type]

**To**: [recipient]
**Subject**: [subject line]

---

[Response body]

---

### Escalation Check
[Confirmation that no escalation triggers were detected, OR flagged triggers with recommendations]

### Follow-Up Actions
1. [Post-send actions]
2. [Calendar reminders to set]
3. [Tracking or logging requirements]
```

The heading names the kind of inquiry being answered. Below it come the To and Subject lines and then the response body, set between two horizontal rules. Two further sections close the output.

The first, "Escalation Check", reports on escalation triggers, which are characteristics of a situation that mean a templated reply should not be used. It takes one of two forms: a confirmation that no triggers were detected, or a list of the triggers that were flagged, together with recommendations.

The second, "Follow-Up Actions", is a numbered list. It covers the actions to take after sending, the calendar reminders to set, and any tracking or logging requirements.

What this layout contains is a draft. The skill instructs Claude to always present it for the user's review before suggesting that it be sent. The skill also states that it assists with legal workflows but does not provide legal advice, and that qualified legal professionals should review generated responses before they go out, especially regulated communications.